Permission comes first when a spoken request involves an outside tool: according to Anthropic's July 23, 2026 announcement, Claude asks before using anything the user has connected during a voice mode conversation. To make an additional tool available, the user opens the Claude app on mobile, desktop or web and adds it under Settings > Connectors.